An operations engineer at a startup is about to launch an AI product and has one nagging worry: what happens if sign-ups climb faster than the capacity her company has arranged with its model provider?

Law&Company met that situation with SuperLawyer, the Claude-powered legal assistant it launched for South Korean lawyers. Anthropic's case study says the platform initially faced scaling challenges as user numbers surged, and that it needed an expansion of its API usage limits, the caps on how much it could call Claude. With support from Anthropic's customer service team, Law&Company resolved the issues quickly and maintained service reliability. The growth behind the strain was substantial: the case study reports that SuperLawyer attracted 6,000 users within 180 days.